**Entra ID sign-in flow** is an Enterprise Admin Console setting for Claude Code's in-app Entra ID sign-in. If it is `device-code` or empty, Claude Code displays `Enter this code on the page` along with a code, and the developer enters that code on Microsoft's page in the browser. Claude Code then shows `Continue as` with the account that signed in and asks the developer to confirm it. When Microsoft's token doesn't name the account, the question is `Did your browser just confirm that you approved this sign-in?` instead.